**Q: I ran the research part of the clinical-trial-protocol skill yesterday and closed the session. The results should be sitting in a JSON file somewhere, right?**

Yes, if the research step reached the point of writing its summary. Anthropic's clinical-trial-protocol skill, in the healthcare plugin of the anthropics/healthcare repository, saves its work in files called waypoints. The research step touches two of them:

```
waypoints/01_clinical_research_summary.json
waypoints/intervention_metadata.json
```

The first is created by the research step, holds the research findings and runs to about 10-15KB. The second is a required input to the step, and the step updates it with regulatory information. According to the skill's README, interrupted workflows can continue from any step.